Overnight, a subtitle translation studio leaves an agent working through a season of television episodes. Now and then it halts for permission to publish a file, and nobody notices until morning. The developer has been considering a cron job that checks each job every minute.

Claude Managed Agents (beta) offers webhooks for this: an application can subscribe to them and receive a notification when a session pauses for input. One cause of such a pause is a tool call that evaluated to `ask`, which happens under the `always_ask` permission policy, or under `auto` when the server reaches no determination.

Once notified, the studio's service can alert the on-call editor. The answer goes back as a `user.tool_confirmation` event with the waiting tool-use event's ID in `tool_use_id` and `result` set to `"allow"` or `"deny"`. The session continues after all blocking calls are resolved.